**Chaining response ids to locate cache misses**

An application can learn where its Claude API prompt cache broke by passing each response's `id` into the following request, with no request bodies stored. The chain begins with `null`, since the opening call has no predecessor, and it must cover every request without gaps:

```json
"diagnostics": {"previous_message_id": null}
```

From the second call onward, the previous response's `id` takes the place of `null`. The server then performs the comparison itself. This opt-in feature is cache diagnostics, available where the platform supports it.